**Kernel setting failures on a VM runner**

Three kinds of kernel failure can appear when testing egress from a self-hosted Claude Code runner installed directly on a VM. `FAIL module smc is loaded or can load`, or the same for `rxrpc`, means the module is not set to `install /bin/false`. `FAIL Multipath TCP is on` means `/proc/sys/net/mptcp/enabled` exists with a value other than 0. `FAIL kernel DNS setting is missing` means `/etc/request-key.d/dns_resolver.conf` lacks the line `create dns_resolver * * /bin/false`. These tests replace the node address tests in `egress-check.sh`, the egress check script for the self-hosted Agent Proxy (public beta), when `NODE` is `none`.